**Q: We're on Enterprise, so surely we can tell Claude by voice to build a spreadsheet?**

Actually, no. Enterprise includes Claude's voice mode for spoken conversations, but not the ability to give Claude tasks in voice mode, meaning having it create or update documents, presentations and spreadsheets while you continue talking.

Voice tasks are offered on Pro, Max, Ultra, and Team plans. On those plans they work in Claude Mobile, Claude Desktop, on the web, and in CarPlay. They are unavailable on the Free and Enterprise plans, and they don't work in Claude for Apple Watch.